Vault credentials in Claude Managed Agents (beta) come in two categories. MCP credentials have the types `mcp_oauth`, `static_bearer` and `wag`, and environment variables have the type `environment_variable`. Each MCP credential is keyed by an `mcp_server_url`. During a session, when the agent connects to an MCP server at that URL, the token is injected automatically.